**Full constant paths for system messages in Ruby v2?**

*I can never remember what sits under `Anthropic` versus `Anthropic::Beta`. I need content, clear-at, and roles.*

Names that start with `Beta` are under `Anthropic::Beta`, and the rest are under `Anthropic`. In Ruby SDK v2, which uses Claude API version `2026-10-21`, that gives you:

- System message content: `Anthropic::SystemMessageParam::Content`
- Beta system message content: `Anthropic::Beta::BetaSystemMessageParam::Content`
- Clear-at: `Anthropic::Beta::BetaSystemMessageParam::ClearAt`, which replaces the removed `BetaMessageParam::ClearAt`

Roles need no work on this front, because the `Role` enum modules stay. For user and assistant content, the constant is `MessageContentParam`, or `BetaMessageContentParam` in beta.